Check the actor's type before mapping the remaining actor fields of an Anthropic Compliance API Security posture activity to Open Cybersecurity Schema Framework (OCSF) 1.6.0. A `system_actor` contributes one value: `actor.service` goes to `actor.app_name`, an attribute that OCSF 1.9.0 deprecates for `actor.application`. A `user_actor` contributes four, and only two stay under `actor`: `actor.user_id` becomes `actor.user.uid` and `actor.email_address` becomes `actor.user.email_addr`. The other two move to separate objects, with `actor.ip_address` written to `src_endpoint.ip` and `actor.user_agent` to `http_request.user_agent`.